A grant writer's assistant app receives material in every shape: PDFs on disk, pasted notes, links to funders' PDFs. Its developer, Ikenna, has been extracting everything into one giant string before calling Claude.

The beta Claude Messages API (`POST /v1/messages`) offers a content block with `type: "document"` instead. Its `source` is one of five kinds:

- base64 PDF: `type: "base64"`, `data`, `media_type: "application/pdf"`
- plain text: `type: "text"`, `data`, `media_type: "text/plain"`
- content blocks: `type: "content"`, with `content` as a string or an array of text and image blocks
- PDF URL: `type: "url"`, `url`
- file: `type: "file"`, `file_id`

```json
{"type": "document", "source": {"type": "url", "url": "https://example.com/guidelines.pdf"}}
```

A funder's linked PDF goes in as above, pasted notes use the plain text source, and PDFs on disk are sent base64-encoded.